**The Organization policy switch and required checks**

The **Organization policy** switch controls whether the shared Claude Approvals rules in a config repository apply across a GitHub organization. While it is off, a repository with no policy file of its own has no such rules to enforce. If the **Claude Approvals** check is required on that repository's default branch, it normally ends neutral. GitHub counts a neutral result as passing.